**Q: Half our services use voyage-3.5 and half use voyage-3.5-lite. What replaces each, and what was the split even for?**

Voyage AI's `voyage-4` follows `voyage-3.5`, and `voyage-4-lite` follows `voyage-3.5-lite`. The two current models aim at different goals. `voyage-4` is optimized for general-purpose and multilingual retrieval quality and strikes a balance between quality and efficiency. `voyage-4-lite` is optimized for latency and cost, which suits services where response time and spend are the main concerns.

Specifications are identical across all four models. The context length is 32,000 tokens, and the embedding dimension (the length of each output vector) can be 256, 512, 1024, or 2048, with 1024 as the default. For lifecycle status of the two 3.5 models, check the model deprecations page in MongoDB's documentation.